**Reading each request's output after a Message Batch finishes**

Getting at the per-request output of a finished batch takes two steps with the Message Batches API in Python. First confirm that the batch is done by retrieving it and testing `batch.processing_status == "ended"`; the Claude Cookbook's October 8, 2024 example makes this check before it touches any results. Then loop over the results for that batch ID. The Anthropic Python SDK method to iterate is `client.beta.messages.batches.results`, found under `client.beta`.

```python
import anthropic

client = anthropic.Anthropic()

def process_results(batch_id):
    batch = client.beta.messages.batches.retrieve(batch_id)
    if batch.processing_status == "ended":
        for result in client.beta.messages.batches.results(batch_id):
            print(f"Status: {result.result.type}")
```